Web fetch carries a security warning on Claude Platform. The tool lets Claude request webpages and PDFs, and enabling it where Claude handles untrusted input next to sensitive data opens a risk of data exfiltration, meaning data leaving the environment. Use it only in a trusted environment or when the data is non-sensitive. Built-in rules restrict which URLs Claude may fetch, yet they leave residual risk that needs careful consideration.